After a December 2026 update, a developer noticed that the hook from his formatting plugin had stopped firing in coding sessions on his laptop. Nothing in the plugin had changed. His company runs Claude Desktop as a third-party (3P) deployment.

The cause lay in the Admin Console. Claude Desktop v19.56994.1 (2026-12-22) changed local Code sessions to apply the hooks and restrictions saved in the Admin Console's Claude Code settings. The exception is a computer whose own Claude Code managed settings keep them out.

His company's console sets `allowManagedHooksOnly`. When it does, hooks of plugins from Claude Desktop stop. The repair belongs to the administrator, who adds the plugin's hooks to the console. Any administrator whose console sets this key has the same job for each Claude Desktop plugin hook that the team depends on.